A finance analyst is collecting evidence on returns from AI coding tools and wants to credit a productivity gain at Stripe to one particular product. Before putting it on a slide, he checks what was actually measured.

Anthropic's Claude Code case study supports a narrower claim. Stripe engineers reported higher satisfaction with their tooling after the rollout of AI coding assistants. "Sentiment's up," said Scott MacVicar, Stripe's developer infrastructure team lead. "People like it. The vibes are good." The team had not, however, isolated metrics attributable to any single AI assistant, and Stripe had enabled six of them. The case study calls the signals positive across the board. The analyst can cite improved sentiment at Stripe, but he has no tool-specific metric that assigns it to Claude Code alone.